An IT administrator is writing an inventory of every tool that Claude can use at his organization, and he needs a quick way to tell which ones belong to the court records add-on. The Bloomberg Law plugin for Claude makes this simple: it lists 17 tools, and every one of them starts with the same prefix.

```
BLAW__docket_
```

The prefix has two underscores after BLAW and one after docket. What follows it describes the action, as in BLAW__docket_search, BLAW__docket_get_metadata, and BLAW__docket_download_entry. To check his inventory, he gathers the names that begin with BLAW__docket_ and confirms that the count comes to 17, the number on the Bloomberg Law marketplace listing.